`impl Future + Send` is the return type that the `CLAUDE.md` of anthropic-sdk-rust requires for the methods of any trait that callers implement. With that signature, users of Anthropic's Rust SDK can write their implementations as `async fn`. Such a trait receives its inputs in one request or context value, which can gain fields. A trait that only the `anthropic` crate itself implements is treated differently: it is sealed, meaning that outside code cannot implement it.